Priya, a developer at a small scheduling-software company, bookmarked a Claude Help Center article months ago because it answered common questions about Anthropic's listing of connectors for Claude. When a teammate asked her a question about that listing, she opened the bookmark and found only a short notice where the questions and answers used to be.

The article she saved was the Anthropic Connectors Directory FAQ, and that FAQ has moved from the Claude Help Center to the Claude developer docs. The old Help Center page at support.claude.com now announces the move and offers two links, "View the FAQ" and "Partnership FAQ". Priya should follow "View the FAQ" to reach the Connectors Directory FAQ in the Claude developer docs, replace her bookmark with that page, and send her teammate the new location instead of the Help Center address.